**Worked example: saving a Security posture file for each linked organization**

A platform team keeps the UUIDs of its linked organizations in `orgs.txt`, one per line, and wants a JSON file of Compliance API Security posture results for each. The team uses a Compliance Access Key for the parent organization with the `read:org_audit` scope (`read:compliance_org_data` would also qualify). A parent key is what lets one loop visit all linked organizations; a key made for a single organization could name only that one.

```bash
while read -r org; do
  curl --fail-with-body -sS \
    "https://api.anthropic.com/v1/compliance/organizations/$org/security_posture" \
    -H "x-api-key: $ANTHROPIC_COMPLIANCE_ACCESS_KEY" \
    -H "anthropic-version: 2026-10-21" \
    > "posture-$org.json"
done < orgs.txt
```

Two headers go with each request. The key travels in `x-api-key`, and `anthropic-version` is mandatory: dropping it produces a 400. The URL ends at `security_posture` with nothing after it, because a query string of any kind also produces a 400.

A quick check of one saved file prints the envelope and counts the controls:

```bash
jq '{type, organization_id, evaluated_at, comments_status, count: (.controls | length)}' \
  posture-91012d09-e48b-438e-a489-1bebfd8fa6f9.json
```

Those are the five top-level fields. In a successful response, `type` reads `security_posture` every time, and `organization_id` repeats the organization's UUID. The `evaluated_at` value is an RFC 3339 time in UTC that applies to every control in the file, and `comments_status` says whether attestation comments were read. The count is at least one, since `controls` is never an empty array.